The Analytics API reports on activity in Claude for Microsoft 365, Anthropic's add-ins for Excel, PowerPoint, Word and Outlook. It breaks out activity per user, per app, per day. Anthropic presented it among the controls for deploying Claude for Microsoft 365 across an organization, alongside OpenTelemetry streaming of prompts, tool calls and document references for Enterprise admins.